**Q: I heard hookify comes with ready-made sample rules. True? Where are they?**

True. The hookify plugin in anthropics/claude-plugins-official includes complete example rules, and its writing-hookify-rules skill points to them at this path:

```
${CLAUDE_PLUGIN_ROOT}/examples/
```

The skill lists three files there. `dangerous-rm.local.md` blocks dangerous rm commands. `console-log-warning.local.md` warns about console.log. `sensitive-files-warning.local.md` warns about editing .env files. The first is described as blocking and the other two as warning, which matches hookify's two rule actions: `block` prevents the operation, while `warn` shows the message and allows the operation to continue.